**Seeing which workflow runs are open in a Kubernetes deployment**

Before you can end background work from dynamic workflows (beta) on a self-hosted Claude Managed Agents server, you need the session ID and run ID of the open runs. Check the server values file first: `earlierNames: true` means the command below needs the earlier object names. Otherwise, on Kubernetes, the `runs` command of `cma-server sched` lists the open runs as written here:

```bash
kubectl -n cma-server exec deployment/cma-server -- /usr/local/bin/cma-server sched -config /etc/cma-server/config.yaml runs
```